**Q: An MCP server went down in the middle of my agent's workflow run and I saw `session.error`. That kills the run, right? I marked it as failed.**

Not by itself. In Claude Managed Agents (beta), a failure in something the session depends on, such as the model, an MCP server, credentials, or billing, puts a `session.error` on the stream of the thread that failed. The workflow run, meaning the server's execution of the multi-agent program your agent wrote, can carry on after that.

Two things have to happen for the run to end this way: the failure makes one of the run's threads fail, and the workflow lets that failure end the run. In that case the run ends with `program_error`. Keep tracking the run until its `workflow_run.status_ended` event arrives, and read `result` there.